**A fix that removes the edit but shifts quality**

Clearing a history edit does not always settle whether a code change stays. In a Claude API preserved-thinking migration, for example on Claude Mythos 5.1, a change may stop invalidating `thinking` blocks and still move the quality eval. That change is recorded and then reverted, with an exception for changes made for safety. Otherwise the change stays in place once the line describing its edit, the attribution line in the `prefix_diff.py` comparison of the first-break requests, turns to MATCH.